Before turning off operator-only authentication on a Claude Platform OAuth app, check which scopes your linked customers approved. In the Linked billing beta, where customers pay for your product's Claude usage from their own Claude organization, switching that setting off leaves customers' own access tokens as the only way to bill. Billing then stops for anyone without such a token. It likewise stops once their connection to the app ends. Both conditions apply to customers who approved nothing but the deprecated `org:billing_attribution` scope.